The founder of a small recipe app wants to know which agent conversations consume the most tokens, and her developer has been adding up counts turn by turn. For Claude Managed Agents on Amazon Bedrock, the totals already come with the beta List Sessions endpoint, `GET /anthropic/v1/sessions`. Each session item has a `usage` field with cumulative token usage:

```json
"usage": {
  "input_tokens": 0,
  "output_tokens": 0
}
```

The `input_tokens` value is the total consumed across all turns of the session, and `output_tokens` is the total generated across all turns. A list response returns only these two figures. The developer's code should allow for missing data, since `usage` as a whole can be null and each of the two counts is optional.